**Q: How do I connect an MCP server to a Managed Agents agent on Amazon Bedrock with the Anthropic Terraform provider?**

Add an entry to the `mcp_servers` list of the `anthropic_beta_bedrock_agent` resource. Each entry requires an `aws_agentcore_gateway` attribute, which has two optional fields:

```terraform
mcp_servers = [{
  aws_agentcore_gateway = {
    gateway_arn = "<gateway ARN>"
    name        = "my-server"
  }
}]
```

`gateway_arn` is the ARN of the gateway, and each server of an agent names a different gateway. `name` is a unique name for the server, 1-255 characters long, and `mcp_toolset` configurations reference the server by it. The list holds a maximum of 20 servers. Every server must be referenced by an `mcp_toolset` in `tools`, and unreferenced servers are rejected.